Setting up the SonarQube command-line interface (CLI) for use with Claude Code can be done through a guided skill, and the CLI's wiring is covered by a check at startup. Both come, together with namespaced slash commands, from SonarQube Agent Plugins, the plugin in the Claude marketplace whose job is integrating SonarQube code quality and security analysis into Claude Code.